Choosing quick setup in litigation-legal, a plugin in Anthropic's claude-for-legal repository, does not lock a user into the defaults it writes. To redo just one part of the setup interview, the user runs `/litigation-legal:cold-start-interview --redo <section>`. To go through the entire interview, which is possible anytime, the command is `/litigation-legal:cold-start-interview --full`. Both commands are named in the closing message of the quick start path of the cold-start interview skill.